An astronomy club's question-answering site runs on AWS, and its volunteer developer is mapping which models could leave a member with a half-finished reply. She wants to start with the AWS platform that names the most models.

The half-finished reply is a classifier refusal. Safety classifiers run on requests and responses, and a decline ends the response before any output or partway through, with `stop_reason` set to `refusal`. Among the three AWS platforms, Amazon Bedrock (bedrock-runtime) has the longest list. It shows the status Available in the Messages API for eleven models: Claude Fable 5.2, 5.1 and 5, Claude Mythos 5.2 and 5.1, Claude Opus 5.6, 5.5 and 5, Claude Sonnet 5.6 and 5.5, and Claude Haiku 5.5. Claude Platform on AWS lists nine and Amazon Bedrock lists eight.

Her code checks `stop_reason` first. A refusal partway through is billed.